The `mcp_server_url` value (Java: `mcpServerUrl`; PHP: `mcpServerURL`; C#: `McpServerUrl`; Go: `MCPServerURL`) decides which Model Context Protocol (MCP) server a vault credential serves in Claude Managed Agents (beta). A vault is a registered collection of credentials, and its MCP credentials have type `static_bearer` or `mcp_oauth`. Matching is done by URL, so `mcp_server_url` must refer to the same server as the `url` in the agent's `mcp_servers` entry. For the entry below, that server is `https://api.githubcopilot.com/mcp/`:

```json
{
  "type": "url",
  "name": "github",
  "url": "https://api.githubcopilot.com/mcp/"
}
```

On Amazon Bedrock, AgentCore Gateways replace server URLs.